**Branching on stop reason while reminding a Haiku executor**

Each response in an agent loop needs one of three reactions: resend when a server tool is pending, stop when no tool was requested, or return tool results. A reminder to consult the advisor model follows those results if the executor has not called it. This Python SDK code, where `run_your_tools` stands for your tool dispatch and `messages` starts with the task, is the nudge loop for Claude's beta advisor tool.

```python
NUDGE_TURN = 2
MAX_TURNS = 10
NUDGE_TEXT = "You have not consulted the advisor yet. ..."
advisor_called = False

for turn in range(1, MAX_TURNS + 1):
    response = client.beta.messages.create(
        model="claude-haiku-5-5",
        max_tokens=4096,
        betas=["advisor-tool-2026-03-01"],
        tools=[
            {"type": "advisor_20260301", "name": "advisor", "model": "claude-opus-5-6"},
            # ... your other tools
        ],
        messages=messages,
    )
    messages.append({"role": "assistant", "content": response.content})
    advisor_called = advisor_called or any(
        block.type == "server_tool_use" and block.name == "advisor"
        for block in response.content
    )
    if response.stop_reason == "pause_turn":
        continue  # server tool pending; re-send
    if response.stop_reason != "tool_use":
        break
    results = run_your_tools(response.content)  # tool_result blocks
    if results:
        messages.append({"role": "user", "content": results})
    if turn == NUDGE_TURN - 1 and not advisor_called:
        messages.append({"role": "user", "content": NUDGE_TEXT})
```